An application that answers questions about documents often needs to show its evidence: which passage supports this claim, and can someone check it? On the Claude API, the feature built for this job is called citations. You supply the documents, and Claude returns its answer together with the precise supporting text for each claim, which makes verification and source display possible. The feature's status is stable.